Leaving a security control unmet and accepting the risk is a decision that another person may want to examine. To bring it to a reviewer's attention, run this query in your SIEM (security information and event management) system against activities from the Compliance API Activity Feed:

```sql
type == "org_security_control_attestation_updated"
AND status == "accepted_risk"
AND actor.type != "system_actor"
```

Activities from a `system_actor` are skipped because an automatic change preserves the status without anyone accepting a risk. The Security posture status that marks the decision is `accepted_risk`.